Customers of a car-parts marketplace complain that the compatibility checker is slow. It is a multiagent setup with several lookup tools, and the developer cannot tell whether a tool is lagging or one agent has piled up too much context.

In the Console session viewer for Claude Managed Agents, open to Developers and Admins, he presses `d` for the Inspector and checks two tabs.

The **Tools** tab lists every configured tool with its call count, failures and median duration. A slow or failing lookup stands out there, and he can jump to any call to read it.

The **Threads** tab shows status, context size and cost for each thread. It also charts context size for the current thread and lets him switch to another thread, so he can view each chart in turn.